After a model upgrade, a C# request that used to work may start failing with a 400, and the final item in `Messages` is worth inspecting. Claude Haiku 5.5, Sonnet 4.6+, Opus 4.6+, Mythos 5/5.1/5.2 and Fable 5/5.1/5.2 reject input whose last entry is an assistant message. With the Anthropic C# SDK, that means a list ending in `AssistantMessageParam`. This pattern is called prefilling the assistant message, and it is unsupported on those models, where `OutputConfig.Format` (structured outputs) should be used.